To decide what to do with a refused Claude API request, an application can start by asking what kind of refusal it received and whether the model in use is one that returns that kind. Claude Platform answers both questions through the refusal category. Each of its values has a documented scope, a list of models that return it, and guidance on handling.